**Briefing: Learning Commons in the Claude marketplace**

Learning Commons is a plugin in the Claude marketplace. Its listing sits at claude.com/marketplace/plugins/learning-commons-knowledge-graph, carries an "Add to Claude" button, and sums up the subject matter in one line: "K-12 standards, skills, and learning progressions." K-12 refers to schooling from kindergarten through twelfth grade.

*What connecting it allows.* The listing names three things that a user can do once Learning Commons is connected to Claude:

1. Align with academic standards. The coverage given is the standards of all 50 states.
2. Break those standards into granular learning components, that is, into finer-grained pieces than the standards themselves.
3. Trace learning progressions.

*What the listing says results from this.* The stated purpose is the creation of teaching material. In the listing's own words, users can "generate more precise, standards-aligned instructional content that supports coherent learning and reflects educational best practices and learning science." That sentence makes four separate claims about the content: it is more precise, it is aligned to standards, it supports coherent learning, and it reflects both best practices in education and learning science. These are the listing's descriptions of the plugin, so anyone repeating them should attribute them to the Learning Commons marketplace listing.